Abandoned projects were the problem that preceded Hostinger's AI builder: many new users grew frustrated and quit before their website or app was finished or launched. These users came from a large group. Business owners and creators who know their own fields well, but who are short on coding skills, design expertise and/or technical knowledge, make up at least half of the company's customers, according to Anthropic's case study. The product launched afterwards with Anthropic for such users is Hostinger Horizons.